After Viktor changed the address of his company's telemetry endpoint, traces and logs from Claude for M365 stopped arriving. He assumes they were rerouted to Anthropic and plans to fix the address next week.

If the add-in refuses the new address, that assumption is wrong. The endpoint is a custom OpenTelemetry collector, one that the organization configures to receive the add-in's traces and logs. Once Claude for M365 has loaded a collector address that it refuses, it sends no traces or logs at all, either to that collector or to Anthropic.

Metrics are not affected, so they continue going to Anthropic. Metric traffic from the add-in therefore tells Viktor nothing about whether his collector address was accepted. Correcting the address to one the add-in accepts deserves priority, because no destination is receiving traces or logs while the refused one is loaded.